Hundreds of sales transcripts, dozens of 100+ page documents, or medium-sized codebases: these were Anthropic's comparisons, given on September 10, 2024, for how much material a team could bring to Claude. Taking in that knowledge, Anthropic claimed, allows Claude to offer guidance that is deep and specific to a function. The capacity being described was the expanded 500K context window of the Claude Enterprise plan.